**Workflow (building with Claude)**

A workflow is a series of calls to Claude meant to solve a specific problem through a predetermined series of steps. The sequence is settled before the application runs, and the developer writes it out in code. Workflows are one of two strategies for multi-step tasks that can't be completed in a single request to Claude. The other strategy is the agent, where Claude figures out how to complete a goal using the tools it is given.